**My understanding is that Claude for Manufacturing's intake skill treats "500 to 2,000" differently from a list of specific quantities. Is that correct?**

That is correct. The `customer-inquiry-intake` skill in Anthropic's Claude for Manufacturing plugin treats quantities as a structure. For a set of quantity breaks, the separate order sizes at which a customer wants pricing, it captures each break as its own entry with its unit of measure. For a range, such as "500 to 2,000 depending on the program", it captures the endpoints and notes that the customer gave a range rather than a set of breaks. The skill's registers reference gives the reason for the distinction: the two ask for different quotes. Neither form is ever averaged into a single number.